An administrator maintains a company proxy that forwards only approved HTTP headers. A team is about to fetch agent session histories through it, and she needs to know which Anthropic-specific headers their requests may carry.

The team is calling the List Events endpoint for Managed Agents sessions, a beta endpoint of the Claude API:

```
GET /v1/sessions/{session_id}/events
```

This endpoint accepts three headers, each of them optional:

- `anthropic-version`, a string
- `anthropic-beta`, an array of `AnthropicBeta` values
- `anthropic-workspace-id`, a string

She adds those three names to the proxy's approved list so that they pass through when the team sets them. The session's identifier is not a header, since `session_id` travels in the path. Filtering, sorting and pagination options such as `types[]`, `order`, `limit` and `page` travel as query parameters.